**The `THREAT_MODEL.md` existence check**

The check on `tm_path` in the Claude Cookbook vulnerability detection agent (April 22, 2026, Python Claude Agent SDK) runs after the interview turn and confirms that the agent really produced its output file. A missing file raises `RuntimeError`, and a present one is loaded with `read_text()`.

```python
tm_path = TARGET_DIR / "THREAT_MODEL.md"
if not tm_path.exists():
    raise RuntimeError("interview agent did not write THREAT_MODEL.md; check the trace above")
threat_model = tm_path.read_text()
```

`TARGET_DIR` is the `Path` of the directory holding the code under assessment.